# Symptoms and fixes: compaction and failed calls in Rust

These entries cover the Claude API Rust SDK (the `anthropic` crate, in beta).

**Compaction was configured, but the request has no beta header.** Compaction is a beta feature, and filling in `context_management` does not add the header. Use the beta `MessageCreateParams`, chain both calls, and send through the beta client:

```rust
use anthropic::types::beta::messages::{
    BetaCompact20260112Edit, BetaContextManagementConfig, BetaMessageParam, MessageCreateParams,
};

let mut params = MessageCreateParams::new("claude-opus-5-6", [BetaMessageParam::user("Hello")], 16000)
    .add_beta("compact-2026-01-12")
    .context_management(BetaContextManagementConfig::new().add_edit(BetaCompact20260112Edit::new()));
let message = client.beta().messages().create(&params).await?;
```

**Compaction blocks are missing from later turns.** The history was probably extended with `message.text()`, which leaves them out. Append the full reply with `params = params.add_message(message);`.

**Rate limits and timeouts land in one generic log line.** A call returns a `CallError` on failure. Split it by variant, and split API errors by `kind()`:

```rust
use anthropic::{ApiErrorKind, CallError};

match client.messages().create(params).await {
    Ok(message) => println!("{}", message.text()),
    Err(CallError::Api(error)) if error.kind() == ApiErrorKind::RateLimit => {
        eprintln!("Rate limited: {error}");
    }
    Err(CallError::Timeout(error)) => eprintln!("Timed out: {error}"),
    Err(error) => return Err(error.into()),
}
```

The last arm passes every other failure up to the caller.

**One exact failure has to be recognized.** An API error has a code as well as a kind. Read it with `error_code()`. To detect an enforced spend limit, test `error.error_code() == Some(&anthropic::error::ErrorCode::EnforcedSpendLimitReached)` on the error inside `CallError::Api`.